`StreamEvent.parent_tool_use_id` in the Python Agent SDK is typed `str | None`, yet its value is always `None`. A `StreamEvent` is a partial message update, received when `include_partial_messages=True` is set in `ClaudeAgentOptions`, and such events are emitted for the main session only. The field therefore cannot tie output to a subagent. For subagent attribution, use complete messages such as `AssistantMessage`.

```python
@dataclass
class StreamEvent:
    uuid: str
    session_id: str
    event: dict[str, Any]
    parent_tool_use_id: str | None = None  # always None
```